`CLAUDE_CODE_DISABLE_NONESSENTIAL_TRAFFIC` is an environment variable that `settings-hipaa.json`, Claude Code's HIPAA settings example in the anthropics/claude-code repository, doesn't set. The example's README explains the omission with two effects of the variable: it turns off the auto-updater, and it leaves WebFetch on. The example blocks WebFetch in its `permissions` block.